**Payment trends and faster reconciliation in Claude**

Understanding payment trends and reconciling transactions "faster, with less friction" are the goals that one Claude marketplace listing sets out for merchants. The listing's route to those goals is to have Claude act as a merchant dashboard that pulls in business insights in real time. These claims come from the claude.com listing of the Razorpay plugin.